A beta header is how a Claude API request reaches experimental features and new model capabilities that have not yet joined the standard API. `thinking-display-titles-2026-12-01` is one such header. It enables thinking titles, the short status lines that the Messages API streams while Claude reasons. In the Anthropic Python SDK, the value is passed in the `betas` list of a call such as `client.beta.messages.stream`:

```python
betas=["thinking-display-titles-2026-12-01"]
```